An onboarding specialist at a ticketing company keeps several standard user setups in Zoom Contact Center. He asks an engineer for a tool that shows one of them and lets him add, edit or remove them.

These setups are user templates, and two classic OAuth scopes govern them. A scope is a named permission that an app requests from Zoom. The Zoom plugin for Claude (`partner-built/zoom-plugin` in `anthropics/knowledge-work-plugins`) lists both in its classic scopes reference:

- `contact_center_user_template:read:admin` has one associated API, Get a user template.
- `contact_center_user_template:write:admin` has three: Create a user template, Update a user template and Delete a user template.

Get a user template appears under the read scope only. For a tool that displays a template and also changes it, the engineer requests both scopes.